`ZOOM_CLIENT_ID` and `ZOOM_CLIENT_SECRET` are the two `.env` keys marked as required in the Team Chat environment variable reference of the partner-built Zoom plugin, which lives in Anthropic's knowledge-work-plugins repository. The first holds the Team Chat app's OAuth identity, and the second is used for OAuth token exchange. Both values come from the same place in Zoom Marketplace: the Team Chat app, under App Credentials.

```
ZOOM_CLIENT_ID
ZOOM_CLIENT_SECRET
```